Viktor tested several Claude models on a difficult job, reconciling conflicting supplier quotes, and only the most capable and most expensive one got enough cases right. He worries that choosing it means overspending.

It is the right choice. When selecting a Claude model, the accuracy floor comes first: the share of test cases a model must get right before it ships, set from what a wrong answer would cost. The floor decides which models are candidates, and cost only chooses among those candidates. On a harder task, the most capable model might be the only one that clears the floor, and then there is nothing cheaper to choose from. A ladder too short to reach the top of a wall is useless at any price.

Viktor's result holds for the prompt and cases he tested, so he should rerun the comparison if either changes.